Dispatchers at a roadside assistance company complain that their helper agent keeps them waiting during calls. The developer wants a quicker setting, and it has to work for two deployments: one on the Claude API and one on Google Cloud.

Claude Managed Agents (beta) offers fast mode, requested with `speed: "fast"` in the agent's model config object. Support depends on both model and platform. Claude Opus 5.5 supports it on the Claude API and on Claude Models on Google Cloud (Anthropic managed). Claude Opus 5 supports it on the Claude API only.

Of those two, Claude Opus 5.5 covers both deployments. On agent create in Python:

```python
model={"id": "claude-opus-5-5", "speed": "fast"}
```

A bare model string would use `standard` speed, so the object form is required. This availability list describes Managed Agents specifically and should not be assumed for Messages API requests.